**`enforced_spend_limit_reached`: two ways out**

`enforced_spend_limit_reached`, a 429 from the Claude API in Claude Platform linked billing (beta), clears in one of two ways: request a higher monthly spend cap for your organization, or wait until the next month begins (UTC). The error means that your organization has reached the monthly spend cap of its usage tier. Resending the request doesn't help, and neither does resending it as one that you pay for.